Ingrid, an amateur genealogist who uses Claude Free, would like to see what information Anthropic holds about her and perhaps have it removed, including anything involved in training. She has been asking Claude in chat to "forget" her and suspects there is a more proper route.

The place to look is Anthropic's Privacy Policy, which explains users' rights over their personal data, including with respect to training activities. These include the right to request a copy of personal data, to object to Anthropic's processing of it, and to request that it be deleted. Anthropic's Trust Center and Privacy Policy explain how to contact the company on a privacy topic. Anthropic makes every effort to respond to such requests, with two cautions for Ingrid: the rights are limited, and the process for acting on requests about the training dataset is complex.